**After a server-side fallback from Claude Sonnet 5.5 to Claude Sonnet 5, I saw `model_binding_mismatch` entries. Same family, so why? And which models would have kept the reasoning?**

Claude Sonnet 5 cannot read `thinking` blocks produced by Claude Sonnet 5.5, so the Claude API left them out of that request and returned 200. The reason `model_binding_mismatch` marks a block that the current model does not read. The other models that read Claude Sonnet 5.5's blocks are Claude Opus 5.5, Claude Fable 5.2, Claude Mythos 5.2, Claude Opus 5.6 and Claude Sonnet 5.6, on every platform that offers both models. A move to any model beyond those five produces the same drops you saw.